"What do we put here now?" reads the comment beside `claude-sonnet-4-5-20250929` in the config of a hotel-review reply tool. A teammate remembers that older Sonnet models were pointed at `claude-sonnet-5-5` and assumes that the same advice holds.

Claude Sonnet 4.5 got a different recommendation. Anthropic's notice of September 30, 2026 told developers using it on the Claude API that it would retire on November 30, 2026, and it named `claude-sonnet-5-6`, Claude Sonnet 5.6, as the replacement. The `claude-sonnet-5-5` recommendation belongs to earlier models such as Claude Sonnet 4 and Claude Sonnet 3.7.

The developer replaces the ID with `claude-sonnet-5-6`, then works through the Claude Sonnet 5.6 migration guide, which holds the migration steps. Running the tool's sample reviews through the new model shows how it performs on this task.